The Ralph Wiggum technique, as the help command of the Ralph Loop plugin for Claude Code presents it, comes down to a short Bash loop:

```bash
while :; do
  cat PROMPT.md | claude-code --continue
done
```

On every pass, `cat PROMPT.md` reads one prompt file and pipes it to `claude-code --continue`. The file named in the loop is the same each time, so Claude is fed the same prompt repeatedly. The help command labels this snippet the technique's core concept.